A game studio's localization agent has background fan-out switched off, and the developer now wants it on, along with a model to consult on difficult lines. The question is what the update must contain.

For Claude Managed Agents (beta) updates that keep the `multiagent_20261001` type, a setting sent with a different `type` replaces the stored setting. Moving `workflows` (dynamic workflows, programs that run many agents) from disabled to enabled therefore gives any omitted fields their defaults. Every object sent needs its `type`, and an enabled `advisor`, the model consulted for guidance, needs its `model`. In JSON:

```json
{
  "multiagent": {
    "type": "multiagent_20261001",
    "workflows": { "type": "enabled" },
    "advisor": { "type": "enabled", "model": "claude-opus-5-6" }
  }
}
```

If the workflow should use existing agents, include `predefined_agents` inside `workflows` in that same update. Amazon Bedrock supports neither this type nor advisors.